**Where does Mutiny's "3x design satisfaction" figure come from?**

Mutiny measured it through in-app asset quality ratings, meaning feedback that users gave inside the product on the sales assets its agents generated. The 3x improvement covers the period since Mutiny made Claude Opus its default model, which happened in late January 2026. The number is Mutiny's own measurement as reported in Anthropic's customer case study, and it refers to design satisfaction specifically, as distinct from the speed and competitive-edge results that came from Mutiny's early customer surveys.